**Items of the `resources` array in a skill entry**

The `resources` array in a `skills/list` entry enumerates the files of a skill, a directory of agent instructions built around `SKILL.md`. SEP-2640, the Model Context Protocol (MCP) Skills Extension proposal created on 2026-04-23 (Final, historical record), requires three fields on each item. `uri` is the file's resource URI, `digest` is its SHA-256 digest, shown with a `sha256:` prefix, and `size` is the length in bytes of the file's raw content. The digest in this example is shortened:

```json
{
  "uri": "skill://pdf-processing/scripts/extract.py",
  "digest": "sha256:f7a8b9c0...",
  "size": 4096
}
```